`created_at` is a read-only string on the `anthropic_beta_claude_tag_slack_channel` data source in the Anthropic Terraform provider (public beta). It gives the time at which the Slack channel was set up for Claude Tag, by whichever route the setup took. The value does not change for as long as the channel's `id` does not.

```hcl
output "created_at" {
  value = data.anthropic_beta_claude_tag_slack_channel.example.created_at
}
```